**A variable typed by hand in the terminal never reaches the app**

Each morning Leila opens a terminal on her Mac, sets an environment variable by hand, and runs `ssh` to her staging server. Her `~/.ssh/config` entry uses a `ProxyCommand`, a command that `ssh` runs to reach the server, and that command reads the variable. In Claude Desktop, the SSH session to the same host fails.

On macOS and Linux, a `ProxyCommand` can succeed in a terminal and fail in Claude Desktop because an environment variable is missing. If the login shell doesn't export the variable when Desktop starts, the command can run without it.

Leila should export the variable in a shell startup file such as `~/.zshrc`, using her own name and value:

```bash
export TUNNEL_ENV=staging
```

Then she quits Claude Desktop and reopens it.